Guaranteed Commitments are what Archera, a cloud commitment platform with a connector for Claude, names as its differentiator. Archera describes a Guaranteed Commitment as a standard cloud commitment that Archera stands behind. The buyer gets committed-rate savings, and the term can be as short as 30 days instead of a lock-in of 1 or 3 years.